**"Manual" in Code Review for Claude Code**

"Manual" is a per-repository review trigger in Code Review for Claude Code, which is available on Team and Enterprise plans but not for organizations with zero data retention enabled. Under this trigger, reviews start only when someone comments `@claude review` on a GitHub pull request (PR). It is useful for high-traffic repos where you want to select which PRs get reviewed.